# Design note: Claude models for a Bedrock service that uses every routing prefix

**Context.** The service calls Claude through Amazon Bedrock's `bedrock-runtime` endpoint. Each deployment forms an inference profile ID from a routing prefix, a period and a base model ID. Deployments exist for `global`, `us`, `eu`, `jp` and `au`, and the team wants the same base model everywhere.

**Candidates.** Eight models accept the full set of five prefixes. The Opus options are Claude Opus 5.5 (`anthropic.claude-opus-5-5`), Claude Opus 4.8 (`anthropic.claude-opus-4-8`) and Claude Opus 4.7 (`anthropic.claude-opus-4-7`). The Sonnet options are Claude Sonnet 5.5 (`anthropic.claude-sonnet-5-5`), Claude Sonnet 4.6 (`anthropic.claude-sonnet-4-6`) and Claude Sonnet 4.5 (`anthropic.claude-sonnet-4-5-20250929-v1:0`). The Haiku options are Claude Haiku 5.5 (`anthropic.claude-haiku-5-5`) and Claude Haiku 4.5 (`anthropic.claude-haiku-4-5-20251001-v1:0`).

**Exclusion.** Claude Sonnet 4.5 is deprecated, so the team drops it from new work.

**Decision.** The service standardizes on Claude Sonnet 5.5, which yields IDs such as `jp.anthropic.claude-sonnet-5-5` and `au.anthropic.claude-sonnet-5-5`.

**Rollout prerequisite.** Access to Anthropic models must be requested on the Model Access page under Bedrock in the AWS Console. Which Anthropic models are offered depends on the AWS region, so each deployment's region is checked against AWS's documentation on model availability by region.

**Lifecycle tracking.** Bedrock is a partner-operated platform, and on such platforms the partner chooses lifecycle dates. A model's deprecation or retirement there can fall on a different date than on the Claude API. The team's calendar therefore takes retirement dates from Amazon Bedrock's model lifecycle page.